Ramp's engineering team selected Claude Code after it had evaluated multiple AI coding assistants and found that Claude Code offered capabilities matching its development needs. According to Anthropic's customer story on Ramp, a financial operations platform, the team particularly valued two things: effective tool integration and strong code suggestions. In the team's view, these set Claude Code apart from other AI models.